While a data source is being repaired, an engineer may hold back a recurring agent's cron firings and still want one run on demand to check the fix. Claude Managed Agents (beta) supports that combination. A paused scheduled deployment ignores its schedule yet accepts hand-fired runs, so `POST /v1/deployments/{deployment_id}/run` triggers a run at once, in the middle of the pause. The operation behind that path is RunDeployment, and the one that silenced the schedule is PauseDeployment.